**Questions and Answers: Where Claude Skills Come From and Where They Can Go**

A skill is a folder of instructions, scripts, and resources that Claude loads when a task needs it. These questions come up when an organization starts using skills from several origins.

**Do other companies publish skills for Claude?**
Yes. The Skills Directory includes professionally built partner skills from Notion, Figma, Atlassian, and others.

**Why are partner skills associated with MCP?**
MCP, the Model Context Protocol, links Claude to external services and data sources. A partner skill is designed to work with the MCP connector from the same partner, so a Figma skill goes with Figma's connector. The pairing enables integrated workflows.

**Can we check uploaded skills for harmful content?**
On the Enterprise plan, yes. An organization can turn on skill scanning, which looks for malicious content in uploaded skills and also in uploaded plugins.

**Will the skills we write work only with Claude?**
No. The format follows the Agent Skills specification, which is an open standard. Any AI platform or tool that adopts the standard works with the same skill format.

**Where is that specification published?**
It is at agentskills.io.

**We build our own AI platform. Is there help for supporting skills in it?**
A reference SDK in Python is available for developers who are implementing skills support in their own platforms.